**`defaultMode: "bypassPermissions"` in project settings**

`defaultMode: "bypassPermissions"` has been ignored since Claude Code 2.1.257 when it appears in `.claude/settings.json` or `.claude/settings.local.json`. In those two files it is treated the same way as `"auto"`, which is also ignored there. To use the `bypassPermissions` mode, a user sets it in user settings or managed settings, or passes the `--permission-mode` flag.

```
defaultMode: "bypassPermissions"
```